One `citation_id` has pointed at two different pages in two separate answers from CAIS's assistant, CAISey. Because of that, Claude is instructed not to borrow a citation entry from a different answer's list and to use only the entry in the answer where the value appeared. Both the observation and the instruction are part of the CAISey rules in the Claude for Financial Advisors plugin from Anthropic.